Deduplicating a chat against a remote session can lose content, since a chat may carry on in a remote session and each can hold material the other lacks. Filtering for browser extension traffic isn't possible either, as neither record type has a field showing that origin. Pulling all chats and all `cowork_remote` sessions, and discarding none as duplicates, is how a Claude Enterprise organization covers these two kinds of Claude in Chrome conversation through the Compliance API.